**Two-person podcast layout example (Zoom Layers API)**

The two-person podcast example in the Zoom plugin's Layers API reference shows a layout pattern for the Zoom Apps SDK. A background is painted on a canvas, and its `getImageData()` result goes to `zoomSdk.drawImage` at zIndex 0. Host and guest are then drawn side by side with `zoomSdk.drawParticipant`, each given a `participantUUID`, position, size, `zIndex: 1` and `cutout: 'person'`, which removes the background.

```javascript
const imageData = ctx.getImageData(0, 0, 1280, 720);
await zoomSdk.drawImage({ imageData, x: 0, y: 0, zIndex: 0 });

await zoomSdk.drawParticipant({
  participantUUID: hostUUID,
  x: 40, y: 100, width: 580, height: 500,
  zIndex: 1, cutout: 'person'
});

await zoomSdk.drawParticipant({
  participantUUID: guestUUID,
  x: 660, y: 100, width: 580, height: 500,
  zIndex: 1, cutout: 'person'
});
```